Routines, in Anthropic's oncall-kit, are the scheduled jobs running in a channel with the Claude on-call agent. Anyone in the channel can stop one, or ask what is running, with these messages:

```
@Claude disable the {{routine name}}
@Claude what routines are set up in this channel?
```

The same list is pinned under "Standing work in this channel" in the channel canvas, Slack's shared doc attached to the channel.